**Where each kind of competitor data comes from**

Approved labels and safety information are taken from FDA documents, located with a web search on accessdata.fda.gov and then fetched. Published efficacy and safety data come from PubMed, while trial design, endpoints and results come from a trial registry. For drug details, mechanism and targets, the place to look is ChEMBL. Conference data, recent news and remaining gaps are handled through web search, and pipeline and competitor data may come from licensed data if the user has it. This mapping is used in the Research phase of Anthropic's asset-comps skill, in the anthropics/life-sciences repository.